How many packaged capabilities can one assistant carry? A publisher of home-repair guides asks this while planning a single helper for plumbing, wiring, tiling and dozens of other trades. The team has prepared 320 skills so far and expects to add about 250 more next year.

On Claude Managed Agents, skills are attached through the agent object, the persisted, versioned configuration that sessions reference by ID. Its optional `skills` field is a top-level array of skill references, and it accepts a maximum of 500.

The current 320 fit on one agent. The projected 570 would exceed the limit by 70, so the team would have to trim the list or divide the trades among more than one agent. An agent that uses no skills can leave the field out, since only `name` and `model` are required.